**Which stream event tells me token usage and why Claude stopped?**

*I iterate over raw events from `client.messages.create(..., stream=True)` in Python. I figured the stop reason and token counts would come with `message_stop`, since that's the last event. Is that where to look?*

Look at `message_delta` instead. In a Claude API stream, that event carries message-level updates, and these include `stop_reason` (why the message ended) along with usage information. That makes `message_delta` the event for tracking token usage. The job of `message_stop` is to fire once at the end and mark the message complete.

If you switch to the Python SDK's `client.messages.stream()` helper, usage is assembled for you. There you call `stream.get_final_message()` and read `usage.output_tokens` and `stop_reason` from the returned message.